A freelance brand consultant ends client calls with a list of promises, then loses the afternoon turning them into projects and invoices and rebuilding the same task boards. Two partner statements in Anthropic's announcement of new Claude for Small Business workflows cover this kind of follow-up.

According to the statement about Zoom and Bonsai, Zoom captures what was said on the call and Bonsai turns it into the work, ready for the owner's OK. Its examples of such work are updating a CRM, starting a project, and getting an invoice out the door.

According to the statement about Jira, Confluence, Loom, and Trello, Claude and the Atlassian connector, which links Claude to those tools, "plan the week, track the campaign, and turn the tasks owners repeat into workflows they don't have to rebuild."